Before a podcast-hosting company's gateway can verify its transcription agent's tokens, it needs public keys to check them against. The developer was about to extract the public half of the private key and hand-write the files.

Self-hosted Claude Managed Agents generates them. For agent identity, the feature that signs a short-lived token naming each agent, `cma-server` has an `export-issuer` command:

```bash
CMA_AGENT_IDENTITY__ISSUER=https://agents.example.com \
CMA_AGENT_IDENTITY__KEY_FILE=./agent-identity/signing-key.pem \
  ./cma-server export-issuer -out issuer-files
```

The two environment variables give the issuer URL, where receivers fetch the keys, and the path of the signing key. The command writes the public keys to `issuer-files/.well-known/`.

The developer then serves `issuer-files` at the root of the issuer's hostname, here `agents.example.com`, with the content type `application/json`. One caution applies: repeating key creation and this export can overwrite the key and publish another, and receivers then refuse the servers' tokens.